**Q: At what point do diminishing returns kick in when raising effort on Claude Opus 5.5 for repo work?**

Right after the first step, going by Anthropic's internal agentic-coding benchmark of 370 repository tasks (Claude Opus 5.5 alone, run September 19 to 20, 2026). Effort is the setting that trades cost for intelligence.

Moving from `low` to `medium`, the model's default, lifted the solve rate from 74.8% to 86.6%, while the cost per attempt went from $0.35 to $0.84 USD. That is 11.8 points for 49 cents.

The later steps bought less. `high` reached 88.4% for $1.38 USD, a gain of 1.8 points. `xhigh` reached 91.1% for $4.11 USD, another 2.7 points at roughly three times the `high` cost.

`medium` and `high` ran five attempts per task; `low` and `xhigh` ran one.